**Q: Isn't it more efficient to give Claude Code all the requirements in one prompt and review at the end?**

Anthropic recommends the opposite in "How to scale agentic coding across your engineering organization". Run tests after each step and review the changes before proceeding. Claude Code can help analyze the test results, but wait until the current functionality works before expanding scope. New requirements come in gradually: write the tests first, then implement to pass them, which the article says prevents scope creep and maintains quality. It suggests focused commands in sequence, such as "write tests for user registration" followed by "implement the registration logic to pass these tests", instead of requesting everything at once.